**Does the Claude Code Advanced Patterns webinar tell you to build a custom MCP tool for every internal service?**

No. Anthropic's on-demand webinar "Claude Code Advanced Patterns: Subagents, MCP, and Scaling to Real Codebases" does cover MCP integrations, which are the connections that wire Claude Code to a team's internal tools and services. It also teaches how to judge when a custom tool is worth building and when a script will do. So the session presents both the custom tool and the plain script as options to weigh, depending on the case, and treats that decision as part of what attendees learn.